A port that is already taken affects the two halves of the copilot-kit-ag-ui quickstart, the Claude Managed Agents × CopilotKit finance assistant, differently. Vite moves to the next free port without help, with the side effect that its printed URL is no longer the usual one. The server has to be moved by hand by setting `PORT`, and during development the proxy target, which points at :8787, also has to be edited in `web/vite.config.ts`.